A Java class that submits a Claude message batch and reads its results needs imports from two packages. The declaration `StreamResponse<MessageBatchIndividualResponse>` shows the split: the outer type comes from `com.anthropic.core.http`, while the type parameter comes from the batches package. For the Message Batches API's non-beta path in the Anthropic Java SDK, that package is `com.anthropic.models.messages.batches`, and it also supplies `BatchCreateParams` and `MessageBatch`.

```java
import com.anthropic.core.http.StreamResponse;

import com.anthropic.models.messages.batches.MessageBatchIndividualResponse;
import com.anthropic.models.messages.batches.MessageBatch;
import com.anthropic.models.messages.batches.BatchCreateParams;
```